**My Zoom bot on Windows writes an `audio.pcm` file, but I hear nothing when I play it. What's wrong?**

The Windows Meeting SDK reference in the partner-built Zoom plugin (GitHub repository anthropics/knowledge-work-plugins) attributes a silent audio file to wrong audio format parameters. Check the sample rate with `data->GetSampleRate()` and the channel count with `data->GetChannelNum()`. Both are methods of `AudioRawData`, and the sample rate comes back in Hz. Then play the file with parameters that match those values. The reference's example is:

```cmd
ffplay -f s16le -ar 32000 -ac 1 audio.pcm
```

If the two methods report values other than 32000 and 1, change the numbers after `-ar` and `-ac` to match.